**Words that start the competition math skill**

Terms like "Putnam", "olympiad", "IMO" (short for International Mathematical Olympiad) and "verify this proof", among others, automatically trigger a competition math skill in Claude Code when the right plugin is installed. A request can be as simple as the following, with the problem text in place of `[statement]`:

```
> Solve this IMO problem: [statement]
```

The skill belongs to math-olympiad, a plugin in Anthropic's `claude-plugins-official` marketplace.